**Marking all 300 of our tools `strict: true`: allowed?**

*We auto-generate tool definitions from an internal service catalog and call `claude-sonnet-5-6` through the Claude API. I'd like strict tool use on every one.*

Not in a single request. The maximum is 256 tools with `strict: true` per request, and that number is the only explicit schema complexity limit for structured outputs. The reason is compilation: the API compiles your JSON schemas, more complex ones take longer, and the limits guard against excessive compilation times. Send a subset of the tools with each request. Internal limits on compiled schema size apply as well, so a request under 256 can still be rejected. Some rules and limits differ on Claude 5.5 and earlier models, so check those separately if you also target them.